After a week of testing, the maker of a podcast-production tool has hundreds of trial conversations with her agent, each one a chat that went on while audio exports ran. She assumes they will vanish once the work is finished and has written no cleanup step.

Her agent runs on Claude Managed Agents with async tools, the beta feature that lets an agent keep responding during tool calls (beta header `managed-agents-2026-04-01`). A Managed Agents session is a stateful resource, with or without async tools. Its transcript persists until she deletes it.

To clear the trial conversations, she has to delete them herself, so deletion belongs in her test routine. The feature is also not eligible for zero data retention (ZDR), apart from self-hosted Managed Agents under Legacy ZDR.